**Q: If I call `calculateUsage()` on the Zoom plugin's JavaScript `UsageTracker` mid-session, it skips anyone who is still connected, right?**

No, they are counted up to the present moment. In this client-side Video SDK tracker, from the minutes-calculation guide of the partner-built Zoom plugin in anthropics/knowledge-work-plugins, the end time is `participant.leaveTime || now`, so the current time stands in for anyone who hasn't left. Each participant's `(endTime - participant.joinTime) / 1000 / 60` is added to the total. The method returns `sessionDuration`, `totalParticipantMinutes` rounded to two decimals, and `participantCount`.

```javascript
calculateUsage() {
  const now = new Date();
  let totalMinutes = 0;
  
  this.participants.forEach(participant => {
    const endTime = participant.leaveTime || now;
    const duration = (endTime - participant.joinTime) / 1000 / 60;
    totalMinutes += duration;
  });
  
  return {
    sessionDuration: (now - this.sessionStart) / 1000 / 60,
    totalParticipantMinutes: Math.round(totalMinutes * 100) / 100,
    participantCount: this.participants.size
  };
}
```